Recovering from a CI failure partway through, then handling a review bot's docstring nit, are steps an agent is forced through before merging in one of Anthropic's Claude Managed Agents exercises. The run takes a sample issue to a merged pull request in roughly 5 minutes. It works against a small repo with a planted bug and a mock `gh` script that keeps its state in `.gh-state/`, all stored in the `orchestrate/` directory of the claude-cookbooks example data. The notebook that runs this chain is `CMA_orchestrate_issue_to_pr.py`.